**Q: Claude apps gateway won't start after I added `autoModeRules` to a policy. Wrong place?**

If you put it in a policy's `desktop:` block, the place is right, so check the gateway version. For Claude Desktop v6.28899.2 (2026-11-19), `autoModeRules` (Auto mode rules) and the Beta key `sshHostSandboxUnavailable` (what happens when the sandbox cannot start on an SSH host) were to be set on a Claude apps gateway under exactly those names in that block.

Gateways before version 2.1.295 won't start with either key there. Later ones start, warn that they can't check the key, and send it on as written. On such a gateway the warning is expected, but the gateway has not validated what you wrote.